Making Claude work as a chart-making assistant for real Flourish projects is the stated purpose of one plugin in the Claude marketplace. It carries the tagline "Turn data into interactive charts you can edit", and its page sits at claude.com/marketplace/plugins/flourish-studio. The marketplace title is simply "Flourish", while the description calls it the Flourish Connector.